Who finds, patches and contains the server processes that employees run on their own laptops for AI tools? The organization's administrators do, through the endpoint and software governance that they already apply to other user-installed programs. The Model Context Protocol (MCP) has no reach into machines that it does not manage, so it cannot list those processes, update them or confine them. An IT, security or platform team should treat a local MCP server as one more type of software package to govern.